**Capping a session at five dollars when tool calls run in the background**

A $5 limit is written as "500", since a Claude Managed Agents (beta) budget amount is counted in cents. Timing matters as much as the unit: the limit has to be part of the request that creates the session, as there is no way to attach one later. This deserves attention when the agent is allowed to work on during open tool calls, which can raise runtime and token costs. That permission comes from `async_tools`, another choice that is locked in by the create request.